**Q: Our prompt has Claude reason in a scratchpad we designed ourselves. It worked well on older models, so it should help Claude Opus 5 too, right?**

The measured result on Claude Opus 5 points the other way. In Anthropic's August 2026 support-desk evaluation of 44 deterministically graded tickets, a hand-rolled scratchpad was one of three patterns from prompts written for older models that lowered accuracy. The other two were the retired thinking setting and contradictory rules. Removing each one restored 7 to 11 points of accuracy on Claude Opus 5. Every pattern was added alone to the same clean system prompt, so the range describes one removal at a time. Check your setup for all three.